A checklist in a film festival's submissions tool ticks off "whichever stage began most recently" each time the agent's bulk screening-notes job reports that a stage finished. That shortcut depends on ordering that Claude Managed Agents (beta) doesn't guarantee.

For a dynamic workflow run, the multi-thread job an agent starts for work with many pieces, the `workflow_run.phase_ended` event carries three fields: `workflow_run_id`, `workflow_run_phase_id` and `phase_started_id`. The last of these matches a phase's end to its start, the earlier `workflow_run.phase_started` event. The checklist should close the entry that `phase_started_id` points to, regardless of its position.

Today phases run one at a time, in the order of the `phases` list, each at most once, so the shortcut happens to work. The API doesn't promise that behavior, and a client should accept more than one open phase at a time.